# Decision guide: is a prompt enough, or does your Claude classifier need RAG?

Retrieval-augmented generation (RAG) means looking up relevant material at request time and adding it to the prompt. For classification, that material is labeled past examples. The Claude Cookbook guide "Classification with Claude", written in Python, offers a reference point for deciding when to add it.

**Measure the prompt-only version first.** With category definitions but no examples in the prompt, Claude Haiku 5.5 labeled 74% of 68 insurance test tickets correctly across 10 categories, well beyond random guessing.

**Then read the per-category scores.**

| Category | Precision | Recall |
|---|---|---|
| Claims Disputes | 1.00 | 1.00 |
| Account Management | 1.00 | 1.00 |
| Billing Inquiries | 0.50 | 0.50 |
| Coverage Explanations | 0.53 | 1.00 |

General Inquiries scored 0.00 recall. Perfect results on some categories beside weak results on similar ones point to missing context for fine distinctions.

**Add RAG when these conditions describe your case:**

- Errors cluster among semantically close categories. Similar past examples help Claude tell such categories apart.
- You have labeled examples and prefer not to fine-tune. Few-shot learning, meaning learning from a handful of examples in the prompt, raises accuracy without fine-tuning.
- Incoming tickets vary. Retrieval is dynamic, so every query receives the examples most relevant to it.

**What RAG adds to the build.** The guide converts all 68 training tickets into vector embeddings with VoyageAI's embedding model. For each new ticket, it finds the 5 nearest training examples by cosine similarity and places them in the classification prompt sent to Claude.